# Ploy: An AI Marketing Plugin for Claude

Ploy is an AI marketing platform that is listed as a plugin in the Claude marketplace. Its listing carries the tagline "Make your website self-optimizing. Grow revenue." and describes the product as one that "turns your website into a growth engine." Both phrases are the listing's own characterization of Ploy.

## Three stated purposes

The listing gives three purposes for using Ploy inside Claude:

1. Building and improving a website.
2. Growing the traffic that reaches the site.
3. Turning more of the site's visitors into customers.

These purposes cover the site itself, the audience that arrives at it, and the customers who come out of that audience.

## Two kinds of visibility

Among the capabilities claimed for Ploy is improving how visible a website is. The listing names two places where that visibility applies, search engines and AI answers, so the claim extends beyond search results alone.

## Access and help

Ploy is tied to an account. The marketplace page has an "Add to Claude" link, and it instructs users to connect their Ploy account to get started. Documentation for the product is published at https://docs.ploy.ai/, and support questions go to support@ploy.ai.